**Taplio: Managing LinkedIn Through a Conversation with Claude**

Taplio is a plugin listed on the Claude marketplace at claude.com/marketplace/plugins/taplio. Its purpose is to let a person run a LinkedIn account by talking to Claude. The listing names three broad activities: scheduling content, pulling inspiration from what Taplio describes as a database of 5M+ viral posts, and getting analytics as plain answers.

Taplio breaks that work into five things Claude does once it has Taplio's tools. Claude researches posts that are performing in the user's niche. It writes drafts meant to sound like the user, drawing on that person's profile and preferences. It attaches images or video, and it queues posts for the user's best times. Finally, it reads analytics back as plain answers, which Taplio contrasts with "another dashboard to decode."

How the plugin reaches LinkedIn is a point Taplio addresses directly. By the company's account, the plugin runs on the user's own Taplio account, which is in turn connected to that user's LinkedIn. Taplio writes that "It is not a scraper driving a hidden browser." The company adds that there is nothing to install and nothing to host, and that no cookie or password is shared.

The plugin has a prerequisite with two parts. The user needs a Taplio account on a plan that includes API access, and that account must have the user's LinkedIn connected.